A market-research agent calls tools many times per job, and its dashboard shows that 60% of input tokens come from stored context. The developer can't tell whether that is good.

The number is the cache-read share: the fraction of input tokens read from the Claude API's prompt cache, which stores repeated prompt prefixes. Anthropic aggregated first-party, direct API usage for the 14 days ending August 23, 2026. It counted an organization's day as an agent loop when caching was used and at least 10 requests carried tool definitions and results, averaging 9 or more prior tool calls.

The median share was 84.2% and the upper quartile 91.7%. The top decile read 95.9% or more for coding, and 94.2% to 94.8% for support, research, data and other agents. At 60%, this agent is well below the median, so its `usage` fields deserve a look for repeated cache writes.